"Where does the conversation go next?" asks a reviewer on a pull request for a screenwriting tool. The tool requests Claude Fable 5.2 and uses client-side fallback, so a declined request is retried on another model from the client, in this case `claude-opus-5`. A writer who got a heist scene from Claude Opus 5 will keep sending notes on it, and the reviewer expects to see extra logic that pins those notes to the same model.

On Claude Platform, client-side fallback does that pinning with its fallback state, which keeps the conversation on the model that answered. Staying on that model is the recommended handling for later turns. Sticky routing does the same job, but it belongs to server-side fallback.

Client-side fallback also handles the earlier `thinking` and `redacted_thinking` blocks for the developer. Claude Opus 5 cannot read the thinking of Claude Fable 5.2, so it answers without that reasoning.